The supported model list for Resumable Messages, the beta feature for resuming a turn on the Claude API, breaks down by family as follows:

- Fable: `claude-fable-5-2`, `claude-fable-5-1`, `claude-fable-5`
- Mythos: `claude-mythos-5-2`, `claude-mythos-5-1`, `claude-mythos-5`
- Opus: `claude-opus-5-6`, `claude-opus-5-5`, `claude-opus-5`, `claude-opus-4-8`
- Sonnet: `claude-sonnet-5-6`, `claude-sonnet-5-5`, `claude-sonnet-5`
- Haiku: `claude-haiku-5-5`

Opus has the most entries, with four, and Haiku has a single one.